Twenty minutes into retiring the Amazon S3 bucket of a crossword-puzzle editor's clue assistant, the developer has seen several refused deletes and one 503. She is drafting a message to Anthropic and wonders if it is too early.

It is, provided that the record shows removal under way. For a `draining` customer-owned bucket under Enterprise Frontier Safeguards (EFS, in beta), she gets the External Storage, Anthropic's record of the bucket, through the Admin API. With `status.removal_started` at `true`, the removal can't be undone, and her job is to repeat the delete every few minutes until it goes through. That can take about 30 minutes. The Anthropic account team is the right contact if the delete is still refused after an hour.

The 503 calls for no repair. It means that nothing changed, so she tries the call again later.